One backend service often handles requests for customers who qualify for zero data retention (ZDR) along with customers who don't. On the Claude API, Claude Platform on AWS, and Claude Models on Google Cloud (Anthropic managed), such a service should decide per request which workspace to use, based on the eligibility results your company obtained for each customer. Changing workspaces has a side effect: some resources in the old workspace become unreachable, so find out which resources are scoped to a workspace.